## Postmortem: a hard kill that blocked the next session

**Setup.** A team ran a long-lived Python `EnvironmentWorker` on one Linux host for a self-hosted Claude Managed Agents environment. Sessions attached a memory store named "User Preferences".

**What happened.** A redeploy killed the worker process outright during a session. The replacement worker then refused the next work item that attached the same store.

**Why.** The worker creates each store's directory when a session starts and deletes it when the session ends, and it refuses a work item if anything already occupies that path. Cleanup depends on how the worker stops:

- A normal session end brings a final sync, up to 30 s of flushing pending uploads, and directory removal.
- Cancellation mid-session omits the final sync, yet changed files are uploaded and the directories are removed.
- A kill runs no teardown whatsoever.

The kill left `/mnt/memory/user-preferences/` behind.

**Recovery.** The team removed the leftover directory, which has to happen before another session attaches that store. Edits in it that had not synced were lost.

**Fix.** `EnvironmentWorker` installs no signal handlers, so the application must turn SIGTERM and SIGINT into cancellation. In Python that means cancelling the task that runs `run()` or `handle_item()`. Here `worker` is the `EnvironmentWorker` instance:

```python
task = asyncio.create_task(worker.run())
loop = asyncio.get_running_loop()
for signum in (signal.SIGINT, signal.SIGTERM):
    loop.add_signal_handler(signum, task.cancel)
with contextlib.suppress(asyncio.CancelledError):
    await task
```

Deploys now send SIGTERM and wait at least 30 s before any hard kill.